**Go code for server-side refusal fallbacks on Claude Fable 5.2**

*What exactly do I send so a declined `claude-fable-5-2` request gets answered by a backup model?*

Use the beta endpoint `client.Beta.Messages.New`, add the `anthropic.AnthropicBetaServerSideFallback2026_07_01` beta, and name the backup model in `Fallbacks`. This Anthropic Go SDK example falls back to Claude Opus 4.8:

```go
params := anthropic.BetaMessageNewParams{
    Model:     "claude-fable-5-2",
    MaxTokens: 16000,
    Betas:     []anthropic.AnthropicBeta{anthropic.AnthropicBetaServerSideFallback2026_07_01},
    Fallbacks: anthropic.BetaFallbacksParamUnion{
        OfBetaFallbackArray: []anthropic.BetaFallbackParam{{Model: anthropic.ModelClaudeOpus4_8}},
    },
    Messages: []anthropic.BetaMessageParam{ /* ... */ },
}
resp, err := client.Beta.Messages.New(ctx, params)
```

With both set, a policy decline is re-served by the fallback model within that one call. The feature is documented only for the Claude API and Claude Models on Google Cloud (Anthropic managed).